An authorization server that accepts HTTPS URLs as client identifiers needs a way to tell MCP (Model Context Protocol) clients about it. In MCP authorization, revision `2026-07-28`, the server makes this known through its OAuth Authorization Server metadata. The URL-as-identifier mechanism is called Client ID Metadata Documents, or CIMD, and the server signals support for it by adding one property set to `true`: `"client_id_metadata_document_supported": true`.